PDFs, images and other binary or structured blocks can't be downloaded from the transcript of a local session, meaning a Claude session on a user's machine, because the Claude Compliance API doesn't return them to Claude Enterprise organizations. Their presence is still visible. Every omitted block leaves behind a `text` block flagged with `truncated: true`, and its text names the type of block that was dropped, using the pattern `[<block type> content not shown]`.